**references/unreal.md in the Zoom plugin's Meeting SDK skill**

`references/unreal.md` is a reference file in the Meeting SDK skill of the Zoom plugin, a Claude plugin for planning, building and debugging Zoom integrations. The plugin lives in the `partner-built/zoom-plugin` directory of Anthropic's `knowledge-work-plugins` GitHub repository. The file is titled "Meeting SDK (Unreal) Pointers" and describes itself as a "Stable pointer for Unreal Meeting SDK wrapper questions." Its first instruction is to start at `../unreal/SKILL.md`, a path given relative to the reference file.